**What happens when a prompt hook runs out of time?**

*I've been assuming that if my `UserPromptSubmit` validation script hangs, Claude Code just refuses the prompt. Is that right?*

By default, no. When a `UserPromptSubmit` command, HTTP, or MCP tool hook reaches its timeout, Claude Code cancels it and discards its output, including any `additionalContext` (the string a hook adds to Claude's context). The prompt still goes to Claude, without that context. The transcript shows a notice that names the hook, the timeout that fired, and the fact that the output was discarded.

To have the prompt blocked instead, set `onFailure: "block"`. A command hook that you run with `async: true` is the exception to this cancel-and-discard behavior.